A Ruby text-to-speech companion for hikers picks a voice for each turn according to who spoke. Since the SDK upgrade every turn plays in the fallback voice, because the speaker lookup comes back empty.

The lookup treats the message like a hash. In Ruby SDK v2, for Claude API version `2026-10-21`, a message instance built with `.new` has no `:role` key in its `to_h`, and `message[:role]` is `nil`. The method `message.role` still returns the role, so the app should call it. If the list is filtered first, `grep` replaces `is_a?(Anthropic::MessageParam)`, which is now `false`:

```ruby
# Before
typed = messages.select { _1.is_a?(Anthropic::MessageParam) }
roles = typed.map { _1[:role] }

# After
typed = messages.grep(Anthropic::MessageParam)
roles = typed.map(&:role)
```